"Context from one must not leak into another" is the rule that the litigation-legal plugin sets for private practitioners who handle many matters, from solo lawyers to small and large firms. The plugin, published in Anthropic's claude-for-legal repository, meets that rule by giving each client or engagement its own matter workspace. Managing those workspaces falls to the `matter-workspace` skill, which describes its own role as a thin layer of file management.